**Q: `Nothing pushed: the sandbox is on`. GitLab repo, Claude Code `/ship`. Meaning?**

Claude Code's sandbox is blocking either your code host or the watch, which is the work Claude keeps doing on a merge request or pull request after `/ship` opens it. A message with the words `Claude Code's sandbox is on, and` means the same thing. Both can appear on GitLab, Bitbucket, or Azure DevOps.

You have two ways forward. Take the step that the message gives, or push the branch yourself. When you next type `/ship` or `/steward`, include any base branch that you named, as in `/ship origin/develop`.